An integration that uses fast mode, 300K output in batch requests, or the earlier computer use tool `computer_20251124` needs a review before a model upgrade on Claude Platform. The models that omit all three are Claude Opus 5.6 and Claude Sonnet 5.6. Running on Amazon Bedrock does not bring the earlier computer use tool back for them. Fast mode alone has a condition: treat it as unavailable on these two models unless Anthropic's docs list it.